A new Claude Agent SDK project counts as finished only when its code has passed verification. Python code needs correct syntax and correct imports. TypeScript code needs every type error fixed, as reported by this command:

```bash
npx tsc --noEmit
```

Claude receives this completion rule, worded "Do NOT consider the task complete until the code passes verification", from `/new-sdk-app`, the command of the Agent SDK Development Plugin (`agent-sdk-dev`) in the anthropics/claude-plugins-official repository.